**Q: A chunk of my cells have a high share of counts from ribosomal genes. I assume that always marks a bad cell?**

That assumption goes too far. The single-cell-rna-qc skill in Anthropic's bio-research plugin carries scverse QC guidelines stating that high ribosomal content isn't always bad, because metabolically active cells have more ribosomes. Ribosomal content is the percentage of a cell's counts that come from ribosomal protein genes, and it can indicate either cell state or contamination. The genes are identified by prefix: 'Rpl' or 'RPL' for the large subunit, and 'Rps' or 'RPS' for the small subunit.